The assumed context window is the size that a Claude Desktop session works with when it runs through an LLM gateway. Behind a gateway, the session can't read the model's real context window from the provider. It therefore derives a window from two inputs: the model ID, and the entry that the user picked in the model picker.